**`context_window.used_percentage` and `context_window.remaining_percentage`**

`context_window.used_percentage` and `context_window.remaining_percentage` are fields of the status line input in Claude Code, added in version 2.1.6 on January 13, 2026. They express the used and the remaining share of the context window as percentages, and they were introduced to make context window display easier.

```
context_window.used_percentage
context_window.remaining_percentage
```